A QA engineer is filing a bug about a coding session from late August 2026, and the form asks which version of the Claude Code command-line tool was involved. She never installed that tool separately. She used the Code tab in Claude Desktop, and her notes record only the app version, v1.37937.1.

Claude Desktop bundles its own Claude Code CLI, so the app version gives her the answer. Claude Desktop v1.37937.1, released on 2026-08-25, updated the bundled Claude Code CLI to version 2.1.246. She can enter 2.1.246 on the form. The number shouldn't be reused for later builds without checking, because the bundled version moves with app releases. Claude Desktop v1.40609.1, released on 2026-08-30, updated it again, to version 2.1.255.